# Decision Guide: Giving Claude for PowerPoint the Right Context

Claude for PowerPoint, the PowerPoint add-in for Pro, Max, Team, and Enterprise plans, can draw on context from several places. The right one depends on what Claude needs to know.

| What Claude needs | What supplies it |
|---|---|
| The deck's look | Template awareness |
| A preference for all PowerPoint conversations | The Instructions field |
| External context | A connector |
| A reusable task recipe | A Skill |
| An open workbook, document, or inbox | Shared context across M365 apps |

**When the need is visual consistency,** rely on the deck itself. Claude reads its slide master, layouts, fonts, and color scheme, uses them for new slides and for edits, and aims to stay template-compliant without adding off-brand elements.

**When a rule should hold every time,** open Settings in the add-in sidebar and write it in Instructions. Brand guidelines such as "use the blue accent color for highlights" fit here, as do a preferred slide structure and recurring context about your workflow. The scope is PowerPoint only: Instructions set in Excel or Word are separate, and PowerPoint Instructions do not apply in those apps.

**When information comes from outside,** use a connector, which pulls external context into the deck.

**When the same kind of task recurs,** apply a Skill, which is a reusable task recipe.

**When the material is in another Microsoft 365 app,** continue in one conversation. Claude for PowerPoint shares context with Claude for Excel, Word, and Outlook, so a conversation can cover the open deck, workbook, document, and inbox together.